A warehouse robotics company has just created a new GitHub organization for its firmware group. An engineer wants Claude to work on that firmware from Slack and wonders whether naming the repository in a configuration list is enough.

The name alone is not enough. With Claude Tag, Claude reaches repositories through its GitHub App, installed in a connected GitHub organization, and that installation determines which repositories the App reaches.

A Claude Tag Bundle gives Claude access to GitHub repositories wherever it is attached in Slack. Each repository added to a Bundle must be in a connected GitHub organization, and the GitHub App must reach it there. Before adding the firmware repository through the Claude Tag API (beta, Claude Enterprise organizations only), the engineer confirms two things: the new organization is connected, and the App's installation reaches that repository.